**Block the request**, chosen under **Failure handling** in Inference hooks (Claude Enterprise), has a wide effect during a circuit breaker trip: users in the organization are blocked until the breaker resets. The reason is that a tripped breaker stops enforcement. Anthropic no longer contacts your AI security server for verdicts on user requests, and your **Failure handling** choice is applied to every inspected request instead.